A new hire on a publisher's automation team is confused. She has heard that agents act dynamically, yet her team lead keeps drawing fixed diagrams of who passes work to whom. She wonders what the diagrams represent.

They represent agentic workflows, as Anthropic's "Building Effective AI Agents" guide uses the term in its chapter on common architecture patterns. An agentic workflow defines the structure of how agents operate, including how they communicate, hand off tasks and collaborate toward shared objectives. The guide draws the distinction that resolves her confusion: unlike the dynamic behavior of individual agents, workflows are predefined and static. The agents inside a diagram can behave dynamically while the structure around them is fixed in advance. The guide names sequential and hierarchical as the two common agent workflow patterns.